After an afternoon rewriting the request she uses to draft grant summaries, a nonprofit coordinator feels the new version is better but can't show it. Anthropic's guide "Best practices for prompt engineering for 2026" says the only way to know whether a prompt is right is to test it, and offers four quick checks:

- Does the output match your specific requirements?
- Did you get the result in one attempt, or did it need multiple iterations?
- Is the format consistent across multiple attempts?
- Are you avoiding common mistakes, such as over-engineering or using every technique at once?

She can run the old and new prompts several times each and answer the four questions for both. To really hone the skill, the guide says, you need to measure prompt effectiveness objectively, which is covered in Anthropic's prompt engineering course at anthropic.skilljar.com.